**Q: New to bar prep here. What does a classic MBE-style question from bar-prep-questions consist of?**

The bar-prep-questions skill, in the law-student plugin of Anthropic's claude-for-legal repository, describes the classic MBE format in three parts: a fact pattern, a call of the question, and four answer choices, of which one is correct. MBE stands for Multistate Bar Examination, the multiple-choice portion of the traditional UBE.

This format is for students on the traditional UBE. For a student sitting the NextGen Bar Exam, the skill tells Claude to refer to the released NextGen sample questions on the NCBE site and mimic that structure instead.